A contractor writes an approval handler that returns an object saying the connection is allowed, with a note explaining why. Every connection still fails, and his note appears nowhere.

His handler is an ask callback for the Anthropic Sandbox Runtime, the function passed as the second argument to `SandboxManager.initialize` to decide hosts that no rule covers. It allows a connection only by resolving to exactly `true`. Resolving to `false` denies, and the violation line reports the generic reason `user denied`.

Apart from the explicit `{ allow: false, reason: '...' }` form, any other answer also denies with the generic reason, whether it is truthy or not. That includes his `{ allow: true, reason: '...' }`, whose reason is not reported. The fix is to return the plain value:

```typescript
if (await userApproves(host, port)) return true
```